**Q: How can Claude tell whether the spoken lines in a video it generated land at the right moments?**

Have it turn the audio into timestamped captions. In the system prompt for your video creation agent, instruct Claude to use the bash tool to run whisper.cpp and generate caption files with timestamps. Those captions let Claude verify where the dialogue was placed in the video. An instruction along these lines does the job:

```
Use the bash tool to run whisper.cpp and generate caption files with timestamps to verify dialogue placement.
```

This is a form of environment inspection, the practice of letting Claude observe the results of its own actions.